If `callTool` (your own function) errors in the TypeScript code below, or the send fails, the loop stops. The code also has no way to recover from a dropped stream or a process restart.

```typescript
const stream = await client.beta.sessions.events.stream(session.id);
for await (const event of stream) {
  if (event.type === "agent.custom_tool_use" && event.evaluated_permission === "allow") {
    await client.beta.sessions.events.send(session.id, {
      events: [{
        type: "user.custom_tool_result",
        custom_tool_use_id: event.id,
        content: [{ type: "text", text: await callTool(event.name, event.input) }],
      }],
    });
  }
}
```

These limits belong to the simple custom tool loop for Claude Managed Agents. All four cases are handled by the reference custom tool loop, which requires `@anthropic-ai/sdk` 1.19.0 or later.